**Does finding a new tool cost the prompt cache?**

It does not, provided the discovered schema is appended to the request and not swapped in. An agent with a large tool library can then pick up a new tool partway through its work and keep its prompt cache intact. Appending is exactly how discovery works in the tool search tool, the server-side Claude API tool that lets Claude locate tools dynamically without loading all definitions into the context window.